A cloud engineer has forked Anthropic's Long-Horizon Coding Agent Demo and wants to know which settings the container needs before she starts a run. The demo (GitHub repository anthropics/riv2025-long-horizon-coding-agent-demo) was built for AWS re:Invent 2025 and is now archived. It is an agent that builds full-stack apps from GitHub issues on AWS Bedrock AgentCore.

Its ONBOARDING.md lists six environment variables that are required and not secret:

- `PROJECT_NAME`: which project to build (`canopy`)
- `BASE_BRANCH`: the branch holding the harness code, the system that runs the agent (`main`)
- `CLAUDE_CODE_USE_BEDROCK`: set to `1` to use the Bedrock endpoint
- `AWS_REGION`: `us-east-1`
- `AGENT_RUNTIME_ID`: the AgentCore runtime ID
- `EXECUTION_ROLE_ARN`: the IAM role for the container

Together they select the project, the code branch, the endpoint, the region, the runtime and the role. The secret `GITHUB_TOKEN` is also required, and it is fetched from Secrets Manager at runtime.